An operator using Linked billing, in beta on the Claude API, is never charged in a customer's place for a request marked for that customer to pay. If the customer can't be billed, the request is refused. This holds for requests that send `billing_policy` as `{"type": "billing_policy", "bill_to": "user_profile"}`. To find out why a call to `/v1/messages` was refused, read the code at `error.details.error_code`.